**What Claude is told after a blocked action in Claude Code**

Before halting to ask the user about a blocked action, Claude is asked to attempt a safer method and complete any work unrelated to the block. It is also told which rule stopped the action, by name. Both pieces of content were added in Claude Code 2.1.268 to the message sent to Claude on an auto mode denial.